A string and a number describe each saved agent that a Claude Managed Agents agent can spawn as a session thread. The string is `id` and the number is `version`, since every such agent is resolved to a specific version. Terraform users read both fields, which are read-only, from the entries of `multiagent.multiagent_20261001.subagents.enabled.predefined_agents` in the Anthropic Terraform provider's `anthropic_beta_agent` data source.